The `zoom-oauth` skill in the Zoom plugin for Claude (GitHub repository anthropics/knowledge-work-plugins) acts as background reference for Zoom auth and token lifecycle behavior. Its frontmatter, the metadata block at the top of SKILL.md, includes these lines:

```yaml
name: zoom-oauth
user-invocable: false
```

The skill sets an order of use: prefer the `setup-zoom-oauth` skill first, and then turn to `zoom-oauth` for the exact flow, scope and error details.